# Troubleshooting plugin customization in Claude

These entries cover plugins in Claude, which are role-based packages of skills and connectors, and the customize session that you start by selecting a plugin and choosing **Edit with Claude** from its menu.

**Claude says customizing is only available in the desktop app.**
Move to Claude Desktop and start the session there.

**You cannot edit the plugin.**
Check its origin. A plugin managed by your organization is closed to your edits, and so is one that a teammate shared with you. Plugins from Anthropic's pre-built set and plugins that you added or built are yours to change.

**A skill still talks about "the CRM" or "the data warehouse."**
Pre-built skills refer to tools by these generic labels. Tell Claude the actual product names, and each skill is mapped to the right connector. Once Salesforce is named, for instance, `/call-prep` reads from it without asking. When the connector you named has not been enabled, Claude puts it on a list for you to connect later, so look there as well.

**A fix you requested did not last.**
Asking Claude mid-session to add a correction to the plugin makes it update the skill, but keeping that update takes another save. Open a session with the plugin, tell Claude what to change, and save the plugin again.

**You are unsure which parts remain generic.**
Begin another customize session and ask:

```
what placeholders are left in this plugin?
```

The first pass does not have to cover everything, and the answer shows what you can fill in next.